**Q: I pointed `claude --plugin-dir` at my marketplace repo, expecting it to read `marketplace.json` and load everything under `plugins/`. No errors, but no skills, agents, or hooks either. Why?**

The flag doesn't work on a marketplace, which is a catalog Claude Code installs plugins from. Given a marketplace root, Claude Code doesn't read `marketplace.json`, so a plugin under `plugins/` isn't loaded, and you see no error about it. Before v2.1.281, Claude Code loaded a marketplace root as one empty plugin named after that directory.

`--plugin-dir` expects a plugin's own root, the directory containing `.claude-plugin/plugin.json`:

```shell
claude --plugin-dir ./my-marketplace/plugins/my-plugin
```

Then open **Installed** in `/plugin` to see the components in the plugin's details pane.